**Q: Two small Claude Code input questions. Can I pull up my subagents when I type `@`? And if I paste something like `!ls`, does it count as a shell command or as plain text?**

Claude Code 2.1.89 (April 1, 2026) covered both. It added named subagents to the `@` mention typeahead, the list of suggestions that appears as you type after `@`, so they show up among the suggestions.

As for pasting, the release made a pasted `!command` enter bash mode, matching what happens when you type `!` by hand. The condition is that the prompt is empty when you paste. So pasting `!ls` into an empty prompt switches to bash mode on 2.1.89 or later.